To learn whether an agent in a newly created Managed Agents session is allowed to spawn session threads, read the response from `POST /v1/sessions` (Create Session, a beta endpoint of the Claude API). When the resolved multiagent configuration has `type: "multiagent_20261001"`, the answer sits in its `subagents` field. A value of `"disabled"` in that field's `type` means no threads can be spawned. A value of `"enabled"` means they can, and two further fields come along: `inline_agents`, on whether unsaved agents may be defined at spawn time, and `predefined_agents`, the saved agents available to spawn.